Kenji is building a Windows app for a chess club's online meetups. To give each member a video tile, he first has to find out who is in the meeting, and he also wants a limit on how many tiles get drawn.

In the Zoom Meeting SDK for Windows, user IDs come from the participants controller. `GetMeetingParticipantsController()` on the meeting service returns it, and its `GetParticipantsList()` returns an `IList<unsigned int>*`, read with `GetCount()` and `GetItem(i)`. The Zoom plugin's Custom UI Video Rendering example, in Anthropic's knowledge-work-plugins repository, walks this list up to a cap named `MAX_GALLERY`:

```cpp
IMeetingParticipantsController* pParticipants =
    pMeetingService->GetMeetingParticipantsController();
IList<unsigned int>* pUserList = pParticipants->GetParticipantsList();

for (int i = 0; i < pUserList->GetCount() && i < MAX_GALLERY; i++) {
    unsigned int userId = pUserList->GetItem(i);
}
```

Inside the loop, the example builds one gallery element for each `userId`. The loop stops at the end of the list or at `MAX_GALLERY`, whichever comes first.